Comments above each function are the house style at a small firm that makes concert-ticketing software. A developer has wrapped the calls that define an agent, configure its container and start a run. She wants each comment to state how that URL path is classed for data handling, and she wonders whether the three differ.

All three share one status, because they belong to Claude Managed Agents (beta). The applicable endpoints are:

- `/v1/agents`
- `/v1/sessions`
- `/v1/environments`

For these endpoints, Managed Agents is not eligible for HIPAA, across all of its sub-features. It is also not eligible for zero data retention (ZDR), except for self-hosted Managed Agents under Legacy ZDR, where self-hosted means running sandboxes on your own infrastructure.

The same comment fits all three wrappers. The sessions wrapper can also note that sessions are stateful resources and that transcripts persist until you delete them.